**Checklist: reviewing what Claude can reach through Claude Tag Bundles**

Use this list when your organization runs Claude Tag from a pipeline (scripts or Terraform configuration calling the Claude Tag API) and has read-only mode turned on. Read-only mode is the organization setting that makes claude.ai and Slack refuse most manual changes. The API is in beta, takes the beta header `experimental-claude-tag-2026-10-21`, and is limited to Claude Enterprise organizations.

**Covered by the mode, with some exceptions**

- A person can't attach or detach a Claude Tag Bundle. Bundles are what give Claude access to things such as repositories.
- A person can't turn Claude on or off, or change setting values like the model and instructions.
- A person can't set up or remove a channel in claude.ai's administrative settings, or disconnect a Slack workspace in claude.ai.
- All of this holds for organization owners too.

**Left open by the mode**

- People can still edit the contents of a Bundle. Because some Bundle changes are allowed, Claude's access can grow even though the mode is on. A Bundle that stays attached to the same place may end up holding a repository that your pipeline never added.

**What your pipeline should compare**

For each Bundle, check the current state against what the pipeline set:

- [ ] repositories
- [ ] plugins
- [ ] credentials
- [ ] domains

**How to read the result**

This comparison catches some of the allowed Bundle changes. A clean result shows that those four items match your configuration, and it doesn't rule out every way a person could have widened Claude's access.